The `thinking` parameter worked differently on Claude Sonnet 5.5 than on Claude Sonnet 5 when the newer model launched on September 28, 2026. Turning off up-front thinking took the type `between_tools` in place of `"disabled"`, at `high` effort or below:

```json
{"thinking": {"type": "between_tools"}}
```

In addition, Claude Sonnet 5.5 thinking blocks were tied to the model and the conversation. Either change could break code written for Claude Sonnet 5.